Nadia administers Claude Desktop for an architecture firm that uses its own inference provider. The designers keep one project per building, and they open each task by hand, then copy results from one task into the next. They want a single conversation per project that hands out the work and follows it.

Claude Desktop on third-party (3P) offers this as project chats. In a project chat, Claude starts a thread for each piece of work and reads what the threads write. It needs Claude Desktop 18.57950.1 or later, and tasks must run on the device. The feature is off until an administrator enables it, so Nadia sets `projectCoordinatorEnabled` to `true` in the configuration source that applies on the device. After that, each project has its own project chat.